Too few tool calls from a search agent or coding agent built on Claude Sonnet 5 can be addressed through a request setting as well as through prompt wording. Substantially heavier tool usage appears in agentic search and coding once the model runs at one of two levels, `high` or `xhigh`. Both are values of the effort parameter, the control that balances capability against speed and cost.